The underwriting co-pilot planned by Pacific Community Ventures (PCV) is designed to have Claude, through the API, read loan applications and pull out the qualitative information that underwriters rely on. Claude will then tag and quantify that information to feed PCV's predictive credit risk classifier, which only reads numbers. At the time of PCV's Claude case study, the team was starting with the backlog by running Claude over historical applications, with every new application to follow. Without Claude, an applicant might go through three or four rounds of phone calls while an underwriter builds an evidence base.